**Can Claude see requests a tab made earlier?**

*Chatty question, sorry! I had a tab open for an hour, a checkout call failed, and then I pointed my Claude browser agent at it. Will `read_network` show that failed call?*

Not if your automation attached after the call happened. In Claude's browser use tool (`browser_toolset_20260801`), `read_network` and `read_console` are executed by your own browser automation, not by Anthropic, and two limits follow. Their history begins at the moment your automation attached to that tab, so earlier requests and log lines are absent. They also return only what your automation is able to capture, even after attaching. To let Claude inspect the failure, have the automation attached first and then reproduce the checkout call.